**Q: I had assumed the Claude Agent SDK for Python and the Claude Code CLI bundled inside it share one version number. Is that how it works?**

They don't share one. The claude-agent-sdk-python project tracks two separate version numbers, stored in different files:

- The **SDK version** is kept in `pyproject.toml` and `src/claude_agent_sdk/_version.py`.
- The **bundled CLI version** is kept in `src/claude_agent_sdk/_cli_version.py`.

Both follow semver, in the form `MAJOR.MINOR.PATCH`, and git tags use the format `vX.Y.Z`. A typical commit log after an automatic release shows how the numbers can differ, with the CLI at 2.1.25 and the SDK at 0.1.25:

```
ccdf20a chore: bump bundled CLI version to 2.1.25
baf9bc3 chore: release v0.1.25
```